When a new model arrives, a team wants a fresh baseline score for its Claude-powered app, and it gets one without rebuilding anything only if the eval was kept. That reuse is as valuable as the harness change merged from the tuning work, which is why the end of a `/claude-api hillclimb` run recommends committing the eval. If nothing has been committed yet, the user picks among three paths: the eval alone, the eval together with its transcripts, or neither. Updated counts of files and sizes, covering all rounds, inform that pick.